Two internal tool servers at a hotel group, one for room rates and one for staff documentation, are meant to appear in claude.ai. The developer wonders which address to give each one, since the internal hostnames mean nothing outside the network.

A Claude Enterprise MCP tunnel supplies the addresses. Every tunnel has a tunnel domain, for example `abc123.tunnel.anthropic.com`. Each Model Context Protocol (MCP) server gets its own route, with a name the developer chooses. That name becomes a subdomain of the tunnel domain, and the route points to the server's internal HTTP or HTTPS URL.

The connector URL combines the route name, the tunnel domain and the server's path. With routes named `docs` and `rates`, and both servers serving at `/mcp`, the URLs are:

```
https://docs.abc123.tunnel.anthropic.com/mcp
https://rates.abc123.tunnel.anthropic.com/mcp
```